If Claude's output on a turn never comes to match the schema, the message reports it through `stop_reason` with the value `schema_enforcement_failed`. An application streaming with `client.beta.messages.toolRunner` (beta, Claude TypeScript SDK) should end its loop there and keep this case out of the retry path that handles dropped connections and unparseable tool JSON.

```typescript
class TruncatedToolInput extends Error {} // rethrown, never retried

const message = await messageStream.finalMessage();
if ((message.stop_reason as string) === "schema_enforcement_failed") {
  throw new TruncatedToolInput("output never matched the schema");
}
```